A junior developer at an insurance broker, Yusuf, has a spreadsheet of Claude add-ons marked for removal. It lists friendly names such as "Claims helper" in one column and long identifiers in another, and he isn't sure which to put in the request.

The Plugins API's Delete Plugin endpoint, available to Claude Enterprise organizations, identifies its target by ID. It takes a single path parameter, `plugin_id`, a string holding the ID of the Plugin, which is prefixed `plugin_`. The value goes at the end of the URL pattern `DELETE /v1/organizations/plugins/{plugin_id}`. With an ID such as `plugin_01JyHfbRkZvD1gW7oTqXc3Ne`, the path becomes `/v1/organizations/plugins/plugin_01JyHfbRkZvD1gW7oTqXc3Ne`. Yusuf should read from the column whose values begin with `plugin_`, and check each row first, since the call permanently deletes the Plugin and every version it holds.